`mcp_servers` in `client.beta.agents.create(...)` declares the GitHub MCP server for a Claude Managed Agents (beta) agent, and an `mcp_toolset` entry in `tools` refers to it by name. The definition stores the server URL and carries no authentication token. In the Python SDK:

```python
agent = client.beta.agents.create(
    name="Code Reviewer",
    model="claude-opus-5-6",
    system="You are a code review assistant with access to GitHub.",
    mcp_servers=[
        {
            "type": "url",
            "name": "github",
            "url": "https://api.githubcopilot.com/mcp/",
        },
    ],
    tools=[
        {
            "type": "agent_toolset_20260401",
            "configs": [
                {"name": "web_search", "enabled": False},
                {"name": "web_fetch", "enabled": False},
            ],
        },
        {"type": "mcp_toolset", "mcp_server_name": "github"},
    ],
)
```